`has_more` and `next_page` control pagination on the Analytics API's beta cost endpoint, `/v1/organizations/analytics/cost`, which Claude Enterprise organizations use for reports such as Claude Tag spend per Slack user. A response with `has_more` set to `true` doesn't contain every row. Repeat the request and pass that response's `next_page` value as the `page` parameter, continuing until all rows are retrieved. With `$NEXT_PAGE` holding the value, the addition to the query string is:

```
&page=$NEXT_PAGE
```